"Nothing goes out until a person approves it" is one rule a team can give Claude for recurring reports in Slack. Related rules have Claude post each draft in a separate thread where an owner edits it, open with changes and pending decisions, link the threads, docs and data it drew on, distinguish what it verified from what it assumed, and flag gaps instead of filling them. Repeated identical edits should prompt Claude to suggest revising the instructions. Anthropic's Claude Tag guide for startups supplies all of these in its starter instruction for reporting and handoffs.